**Shape of an `mcp_toolset` `configs` entry**

A `configs` entry inside an `mcp_toolset` adjusts one tool of a Model Context Protocol (MCP) server in Claude Managed Agents (beta). It accepts `name`, `enabled` and `permission_policy`, and nothing more.

```json
{ "name": "get_issue", "enabled": true }
```

Entries in the built-in agent toolset take a `type` field, but MCP tool entries do not. The web settings offered on `web_search` and `web_fetch` don't apply to MCP tools either.